**Managing Claude Enterprise groups and their members programmatically**

An organization that wants to handle the groups in its Claude Enterprise tenant through code has eight beta operations available in the Claude API. It can make a new group, see all groups, fetch one by ID, rename one or delete one. It can also see who belongs to a group, put a User in and take a User out. These operations are the beta organization RBAC Groups endpoints, and every one of their paths begins with the same prefix:

```
/v1/organizations/rbac_groups
```